**Exported today's Access Transparency events and want to check them right away with `axt-verify events FILE`. What if the newest ones aren't in a checkpoint yet?**

The command waits up to a minute for a covering checkpoint, the signed statement that commits to the transparency log (in beta) up to that event's index. It waits because, unlike `run`, it has no later run to settle a pending event. If no such checkpoint is published in time, the event is reported as not yet covered and the exit status is `3`. Run the command again later.

Note the date of that first result. The same event reported as not yet covered on two runs at least a day apart is a verification failure, to be escalated to Anthropic like exit status `1`.